**How to find a legal skill with the Lawve AI plugin**

Lawve AI is a Claude marketplace plugin for browsing a curated library of legal AI skills, presented under the line "Discover expert-written skills for legal work". These steps describe how a user gets from a legal task to a skill that fits it.

1. **Open the listing.** The plugin's page is at claude.com/marketplace/plugins/lawve-ai, and it has an "Add to Claude" link.

2. **Name the workflow.** Each skill in the library covers one specific workflow, so it helps to state the task in those terms. The workflows that the listing gives as examples are contract review, NDA analysis, GDPR compliance, legal drafting and jurisdiction-specific research. Someone with an NDA to examine would describe the task as NDA analysis.

3. **Search the catalog.** The search is done from inside Claude, and its purpose is to find the skill that fits the task at hand.

4. **Preview the instructions.** Once a skill turns up, the user can preview its instructions, which the listing describes as practitioner-authored.

The Lawve AI plugin provides two tools, whose names both begin with `lawvable_` and not with the plugin's own name:

```
lawvable_search_skills
lawvable_get_skill_manifest
```